Where does the ID go? A developer of a personal-budgeting coach wants each Claude request tied to the profile of the person it is made for. Her first draft adds the value as an HTTP header. The app talks to Amazon Bedrock's `bedrock-runtime` endpoint, which serves the `InvokeModel` and `Converse` APIs.

The feature involved is user profiles, and `bedrock-runtime` supports it under two conditions. First, the user profile ID is sent in the request body, not in a header, so her draft needs the value moved into the body. Second, the request must use one of the models that accept a user profile ID, so she should check her chosen Claude model against that list before shipping the change.